**Q: For a review of srt's MXC backend: can I write down that MXC guarantees localhost is closed to everything but the proxy?**

No. The README of the Anthropic Sandbox Runtime (srt) says that under this backend "Loopback with a proxy is closed by measurement, not by promise."

MXC 1.0 refuses a host proxy unless `ingress.default` is `allow`, and a proxy without an app identity also needs host loopback allowed. On Windows 11 25H2 (build 26200.9711), that request still admitted no inbound connection, from loopback or the LAN, and it blocked outbound connections to loopback ports other than the proxy's. Those two results are observations on that build, and MXC documents no guarantee of either one.